**I've never written an incident update before. What format does the Engineering plugin's incident-response skill use for one?**

The incident-response skill in Anthropic's Engineering plugin supplies a Markdown template for status updates. Its header carries the severity (SEV1 to SEV4), the status, the impact and a last-updated timestamp:

```markdown
## Incident Update: [Title]
**Severity:** SEV[1-4] | **Status:** Investigating | Identified | Monitoring | Resolved
**Impact:** [Who/what is affected]
**Last Updated:** [Timestamp]
```

The four status values are Investigating, Identified, Monitoring and Resolved. Four sections follow the header. Current Status says what is known now, Actions Taken lists what has been done, Next Steps gives what is happening next with an ETA, and Timeline is a table with Time and Event columns.